A father learns late one night that his adult daughter was sexually assaulted. He wants to know whether anyone will talk to him at that hour, whether it costs anything, and whether family members can reach out at all.

RAINN, the Rape, Abuse & Incest National Network, serves people in his position. For over 30 years it has connected survivors of sexual violence with confidential support through its National Sexual Assault Hotline and its online services. The hotline is staffed by RAINN support specialists, whom CTO William Bondurant describes as highly trained, trauma-informed professionals. They provide free, confidential, 24/7 crisis intervention and support for survivors and for their loved ones. The father can therefore make contact that same night at no cost, and so can his daughter when she is ready.